**I've never written a line of HTML in my life. If I use the Constant Contact app for Claude, am I going to have to code the email myself before I can see what it looks like?**

No. The Constant Contact app's listing in the Claude marketplace says that you describe the email you want and the app generates the HTML, the markup code that an email's layout is written in. The app then renders a live preview, so you see the email itself and can judge the result by looking at it. Your starting input is a description. You might ask for a short announcement about a shop's new opening hours, for example, and the app would produce the HTML and the preview from that request.